**Idle compaction in the VS Code extension and Claude Desktop**

Idle compaction is the summarizing of a long conversation that has been left alone for a while. The Claude changelog entry titled "Long idle conversations get summarized in VS Code and the desktop app" describes where the feature runs and what sets it off.

Two conditions must both hold. The conversation has to be 200K tokens or more in size, and it has to have been idle for about an hour. Once both are true, the conversation gets summarized. The summary matters when the user returns: if the prompt cache has expired, the next message sends the summary instead of the whole conversation.

According to the changelog, the feature also runs in the VS Code extension and in the Code tab of Claude Desktop. Within the Code tab, it applies to two kinds of session, those running on the user's own machine and those running over SSH.

The user is told when a summary has been made. On coming back to a compacted conversation in either the VS Code extension or the Code tab, the user sees a notice that says "a summary written while you were away."